**Bottom-left corner: an ambiguous place to begin**

The bottom-left corner of a Claude model × effort grid is the weakest tier at low effort. As a starting point for a cost search it has a structural flaw. When that cell misses the quality floor, quality could be recovered by moving up a tier or by raising effort, and nothing indicates which route to take until both are probed. The top-left corner, the highest cost-plausible tier at low effort, avoids this: passing prunes cells in one direction and failing prunes them in the other.